The Chatbot Lifecycle is one of three architecture patterns in the Zoom Team Chat skill (`build-zoom-team-chat-app`), part of the Zoom plugin in anthropics/knowledge-work-plugins. The skill writes it as `User Action → Webhook → Process → Response`. A user does something in chat, a webhook carries that event onward, the event is processed, and a response follows. The other two patterns cover LLM integration and approval workflows.